**Timeline of a Zoom Meeting SDK Session in Unreal, from Startup to Teardown**

This timeline follows the order of work described in the Meeting SDK Unreal 5-Minute Preflight Runbook, a file in the partner-built Zoom plugin of Anthropic's knowledge-work-plugins repository.

**Startup.** The application initializes the SDK and registers its event handlers. Registration belongs to this first stage, ahead of authentication and joining.

**Authentication.** The SDK session or token is authenticated next.

**Entry.** With authentication done, the application joins or starts the meeting or webinar, presenting credentials that suit the role.

**In the meeting.** The fourth stage is the handling of in-meeting events and of network and media state updates. The runbook sets three expectations for this handling. Changes in meeting or session state are correlated with participant identity and role. Reconnect and waiting-room transitions are handled explicitly. Callback, promise and event handlers are kept idempotent, meaning that a repeated call has no additional effect, so that duplicate actions are avoided.

**Exit.** The application leaves the meeting and releases SDK resources cleanly.

**Teardown.** Listeners and subscriptions are removed when the component or the app is torn down.

**Before a release update.** The team re-checks the quarterly version enforcement windows.

Listeners appear at both ends of this sequence, and the runbook's decision tree connects them to one specific symptom. When event behavior looks random, it says the cause to check is listeners that were attached more than once or detached too early. The two moments to inspect in that case are the point where handlers are registered and the point where they are removed.